**Q: After creating a vault in Claude Managed Agents, do I get back only an ID? I'd like to store the timestamps too without a second request.**

The create call returns the full vault record, timestamps included. A vault, part of the Managed Agents beta (header `managed-agents-2026-04-01`), collects one end user's credentials, and a new one looks like this:

```json
{
  "type": "vault",
  "id": "vlt_01ABC...",
  "display_name": "Alice",
  "metadata": { "external_user_id": "usr_abc123" },
  "created_at": "2026-03-18T10:00:00Z",
  "updated_at": "2026-03-18T10:00:00Z",
  "archived_at": null
}
```

Besides `id`, you receive `"type": "vault"`, the `display_name` and `metadata` you sent, `created_at` and `updated_at`, and `archived_at`, which is `null` on a freshly created vault.